Stored data stays intact, yet the part protected by your key becomes temporarily unreadable to Anthropic: that is the effect of a key management service outage on a Claude Platform workspace. The loss of decryption begins when the key stops working and ends when the service is reachable once more. It applies to workspaces that use a customer-managed key (CMEK), a key you hold yourself and can obtain access to through Enterprise Data Controls or the beta Enterprise Frontier Safeguards.